Meeting notes for a city choir are summarized by a small Cloud Run service. Its volunteer maintainer has the Google account's address and numeric ID written down, and wants a concrete example of the settings that admit this one service to the Claude API.

Workload Identity Federation (WIF) fits: the service exchanges its Google-signed identity token for a short-lived Claude API access token, and a federation rule's `match` block states which tokens qualify. A narrowly scoped block looks like this:

```json
"match": {
  "audience": "https://api.anthropic.com",
  "claims": {
    "sub": "104892101234567890123",
    "email": "inference-worker@my-project.iam.gserviceaccount.com"
  }
}
```

The maintainer substitutes the service's own values. `sub` is the complete numeric unique ID, matched exactly. `email` is the service account address, and `audience` is the value requested from the metadata server. The block contains no `subject_prefix`, because Google IDs have no stable prefix and a trailing `*` would match service accounts in any Google Cloud project.